**With Claude's context editing, I figured I should clear old tool results as often as possible to keep the context lean. Correct?**

It's the other way round: clear rarely and in large batches. Context editing removes stale tool results from the conversation, and every clear costs a prompt cache write. Many small clears mean paying for many writes, while a few big ones limit that expense.

Writes are the expensive side of caching. A write to the 5-minute cache is priced at 1.25x the input price, whereas a read costs a small fraction of the input price that varies by model. Check the net result as well: in Anthropic's 20-issue triage run on an earlier Claude model without preserved thinking, context editing added 73% to the cost.